A provider relations associate knows that a cardiologist in Denver has a surname starting with "Mc" but has no identifying number for him. The NPI MCP connector's `npi_search_providers` tool fits this situation, according to the Healthcare MCP Tool Reference in Anthropic's Prior Authorization Review Skill, located in the `anthropics/healthcare` repository.

`npi_search_providers` searches providers by name, location, specialty or organization, so it works without the 10-digit NPI number that identifies a provider. It supports wildcards, which helps when only part of a name is known. Results can be filtered by provider type: NPI-1 for individuals and NPI-2 for organizations. Since the associate is looking for a person, the NPI-1 filter is the one to apply. A search for a hospital or group practice would use NPI-2.